"Write something about our new hours" is the kind of request that Owen, who owns a bicycle repair shop, types into an AI tool. What comes back rarely resembles what he pictured, and he suspects that the fault lies in how he asks.

Clear communication with AI is the subject of Description, one of the four competencies taught in the Claude Academy course "AI Fluency: Framework and foundations." (The others are Delegation, Discernment, and Diligence.) The course divides the skill into three kinds: Product Description, Process Description, and Performance Description. It pairs them with foundational prompting techniques. Owen needs no particular background to start, since the course is meant to be useful at any stage of AI expertise, and by the end he should be able to communicate clearly with AI using all three kinds.